Before her Monday shift, a marketing assistant named Ilse has only a few minutes. She has heard that skilled AI users share certain habits, and she has tried writing her own checklist, but her entries are vague and give her nothing to practice.

Claude Academy's tutorial "The 4 Ds of AI Fluency — Behavioral Indicators" replaces that homemade list. It gives the full list of AI fluency behaviors cited in the Anthropic Education Report. The tutorial works as a quick reference: it shows what each behavior looks like and sets specific tactics beside it to try in day-to-day work. The four Ds in its title are Delegation, Description, Discernment, and Diligence. Ilse can find it in the AI Fluency collection, in the group called "Understand how AI behaves".